# Troubleshooting: a Claude token count on Google Cloud isn't working

**Situation.** A curl call to the Token Count API on Google Cloud doesn't return a token count. This API, in Claude's beta Messages API, counts the tokens in a Message without creating one.

**First check: are parts of two endpoints mixed?** Google Cloud offers Claude token counting at two addresses, and each host goes with its own path ending:

- Google managed: `aiplatform.googleapis.com`, ending in `publishers/anthropic/models/count-tokens:rawPredict`.
- Anthropic managed: `claude.googleapis.com`, ending in `workspaces/$ANTHROPIC_GOOGLE_CLOUD_WORKSPACE_ID/invoke/v1/messages/count_tokens`.

A URL that pairs the first host with the second ending, or the reverse, matches neither one.

**Second check: does the smallest request work?** For Google managed, cut the call down to a version, a model and a single user message:

```bash
curl https://aiplatform.googleapis.com/v1/projects/$ANTHROPIC_VERTEX_PROJECT_ID/locations/global/publishers/anthropic/models/count-tokens:rawPredict \
    -H 'Content-Type: application/json' \
    -H "Authorization: Bearer $(gcloud auth application-default print-access-token)" \
    -d '{"anthropic_version": "2026-10-21", "model": "claude-opus-5-5", "messages": [{"content": "Hello, world", "role": "user"}]}'
```

Confirm that `ANTHROPIC_VERTEX_PROJECT_ID` holds your project ID in the current shell, since an unset variable leaves the project segment of the URL empty. Run `gcloud auth application-default print-access-token` alone to see that it prints a token.

**Third check: add the other fields back one at a time.** Beside `anthropic_version`, `model` and `messages`, the Google managed body takes these fields:

- `system`, an array of text blocks such as `[{"text": "Today's date is 2024-06-01.", "type": "text"}]`.
- `thinking`, for example `{"type": "adaptive"}`.
- `tools`, where each tool carries both a `name` and an `input_schema`.

Watch the quoting when adding text. Inside a single-quoted `-d` argument, an apostrophe is written as `'\''`, as in `Today'\''s`.